Code execution, Agent Skills, programmatic tool calling and the Files API are available for Claude in Microsoft Foundry only on deployments hosted on Anthropic, where inference runs on Anthropic infrastructure. A deployment hosted on Azure, where inference runs on Azure infrastructure, answers requests that use any of them with a `400 Bad Request` error by design. Claude Code detects Azure-hosted deployments and adapts its feature set automatically.